**`RBACGroups.Members.Remove` in the Anthropic Go SDK (beta)**

`client.Beta.Organization.RBACGroups.Members.Remove` removes a member from an RBAC (role-based access control) group. The beta method sends DELETE /v1/organizations/rbac_groups/{rbac_group_id}/members/{user_id} and returns `*anthropic.BetaDeletedRBACGroupMember` with an `error`. Its arguments in the Anthropic Go SDK are a context, a `userID` string, and an `anthropic.BetaOrganizationRBACGroupMemberRemoveParams` value. That string argument is the exception on this service, since `Members.List` and `Members.Add` expect `rbacGroupID` in the same position.

```go
var body anthropic.BetaOrganizationRBACGroupMemberRemoveParams
res, err := client.Beta.Organization.RBACGroups.Members.Remove(ctx, userID, body)
```